**My Claude Code plugin declares `userConfig` options, so I assumed `/plugin install` always pops up a settings dialog. It didn't. What decides that?**

Declaring options isn't enough. When you install with `/plugin install <plugin>` inside a session, or from the Discover tab in `/plugin`, the configuration dialog opens when some option meets all three conditions: it is marked `required`, it has no `default` value, and it hasn't been set yet.

If you saw no dialog, check your options against that list. You can still open the dialog after installing by running this in a session:

```text
/plugin configure my-plugin@my-marketplace
```

Other install routes, such as `claude plugin install` in the shell, follow different rules.